Passing a variable such as `NODE_ENV` to the dev server that Claude Desktop's Code tab previews takes a set of key-value pairs, written like `{ "NODE_ENV": "development" }`, in that server's entry in `.claude/launch.json`. Since this file gets committed to the repo, the pairs must hold only non-secret values. The object field that takes them is named `env`.